# Field guide: which Workspace attribute answers which question

The `anthropic_beta_workspaces` data source of the Anthropic Terraform provider (public beta) returns a list called `items`. Each entry is one Workspace, and all of its attributes are read-only.

| Question | Attribute |
|---|---|
| Which Workspace is this? | `id`, `name` |
| When was it created? | `created_at`, an RFC 3339 datetime string |
| Has it been archived? | `archived_at`, an RFC 3339 datetime string, or `null` if not archived |
| What color represents it in the Anthropic Console? | `display_color`, a hex code |
| How is it labeled? | `tags` |
| Which user profile is attached? | `user_profile_id` |
| How is its data encrypted? | `compartment_id`, `external_key_id` |
| Where do storage and inference happen? | `data_residency` |
| Where does retained inference data go? | `inference_data_privacy` |

**Encryption.** `compartment_id` names the Workspace's encryption compartment, and its use depends on the cloud. An AWS KMS customer-managed encryption key (CMEK) that isn't bound to a user profile is scoped to the compartment by referencing the value in its key-policy condition. For GCP and Azure no reference is needed, since Anthropic enforces the binding automatically. `external_key_id` can be written once, and an attached key cannot be swapped or removed. Rotating the underlying key on the cloud KMS changes the key material and leaves `external_key_id` the same.

**Location.** `data_residency` has three parts. `workspace_geo` gives the data storage region, can only be "us", and cannot change after creation. `allowed_inference_geos` is the list of permitted inference geos, where `["unrestricted"]` stands for the API value "unrestricted" and means that all geos are allowed. `default_inference_geo` supplies either "global" or "us" to requests that leave the parameter out.